Subscription cancellation and project deletion on Claude Models on Google Cloud (Anthropic managed) have no detaching effect on customer-owned storage. After either action, a workspace in Enterprise Frontier Safeguards (EFS, in beta) is still on its bucket. Work through the steps to stop using the bucket beforehand, from closing open Safety Cases and moving workspaces off to removing Anthropic's grants, and cancel or delete once those are finished.